`shared/replies.md` in the Claude for Manufacturing plugin sets rules for choosing the right company's memory pages. When more than one `Plant setup:` page exists and no company has been named, the skill asks which plant before reading any page. A company's open work is the page titled exactly `Open work: <company>`, using the same company string as its setup page, and two companies' open work is never merged. With no setup page at all, the skill still creates the Open work page, titled from the company the person names. If they name none it asks, and it never uses "unnamed plant".